A graduate student must hand in a paper with one inch of white space on every side, and he builds his Word file from a script. He cannot tell where page edges are set or what unit the numbers use.

In the `docx` JavaScript library, margins are a property of a section, placed under `properties.page.margin`. The docx-js.md tutorial in the docx skill of the Resume Generator demo, from Anthropic's claude-agent-sdk-demos repository, states that 1440 equals 1 inch and calls that the standard margin. It also advises keeping margins consistent.

```javascript
sections: [{
  properties: { page: { margin: { top: 1440, right: 1440, bottom: 1440, left: 1440 } } },
  children: [/* content */]
}]
```

With 1440 on the top, right, bottom and left, his page gets the one-inch border he was asked for.